**Q: What does DXC Technology actually do in insurance? I keep seeing its name in Anthropic's customer stories, but I don't think it sells policies itself.**

DXC Technology runs the core systems that the global insurance industry works on. According to Anthropic's customer case study, DXC has 1,100 customers, ranging from carriers to brokers and third-party administrators, and those customers run billions of policies on DXC's platforms. The platforms touch between five and seven trillion dollars in annual premiums. Carriers worldwide use them to underwrite, service their books and settle claims. The case study classes DXC as a large North American company in the insurance industry and describes how it put Claude into Assure, the orchestration platform that connects its portfolio.